**Q: Does the Grep tool's `count` mode count lines or occurrences? I need to label the number correctly in a TypeScript Agent SDK app.**

It usually counts lines. In `count` mode, the `Grep` tool reports the number of matching lines per file, so a line that contains the pattern twice adds one to that number.

One case behaves differently. When the `multiline` input is `true` and the pattern can match a line break, `count` mode counts matches instead. Both conditions have to hold, so setting `multiline` to `true` with a pattern that can't match a line break leaves the count as matching lines. Label the figure "matching lines" by default and "matches" for that multiline case.